**Q: If I archive an MCP tunnel on Claude Platform, is there a grace period before it goes dark?**

No, archiving takes effect immediately. An MCP tunnel (a research preview feature that routes traffic to MCP servers running in your private network) stops accepting connections as soon as you select **Archive** in the Claude Console. Move any agents that depend on the tunneled servers before you do it, because the action is also permanent.

If your goal is only to replace the tunnel token, use **Rotate token** on the tunnel's detail page. Rotation invalidates the current token and issues a new one without severing cloudflared connections that are already established, so you can redeploy with the new value while the old connections drain.